Before checking a Claude-powered subtitle-cleanup tool against 300 sample clips, a developer at a video-editing startup wants a dollar figure. His plan is to eyeball a typical transcript, guess its token count, and cross-check with averages from last quarter's logs.

Neither step gives a dependable basis. Guessed token counts are routinely off by 3-10×, and a cost estimate for an eval (a graded run of the app over a set of test inputs) should come from a pilot instead of a survey of historical logs. A pilot is a small measured run of the eval itself.

The method has three steps. Run at least one measured pilot, after getting an explicit OK because it makes paid calls. Read the `usage` data that the run produced. Then multiply from the pilot's measurements up to the full set of 300 clips, and give that figure as the estimate.